**`client.beta.messages.create` with a tunneled MCP server (Python)**

In the Anthropic Python SDK, `client.beta.messages.create` reaches a Model Context Protocol (MCP) server behind an MCP tunnel on Claude Platform (research preview). This call uses `claude-opus-5-6` and the MCP connector's `mcp-client-2025-11-20` beta. The toolset's `mcp_server_name` repeats the server's `name`, here `echo`.

```python
client = anthropic.Anthropic()

response = client.beta.messages.create(
    model="claude-opus-5-6",
    max_tokens=1000,
    messages=[{"role": "user", "content": "Use the hello tool to greet tunnel."}],
    mcp_servers=[
        {
            "type": "url",
            "url": "https://echo.YOUR_TUNNEL_DOMAIN_HERE/mcp",
            "name": "echo",
        }
    ],
    tools=[{"type": "mcp_toolset", "mcp_server_name": "echo"}],
    betas=["mcp-client-2025-11-20"],
)

print(response)
```